When a faster Claude application has to answer as well as it does now, each candidate change is run against the project's eval, its own test of quality, and compared with the current score. Candidates that match or beat that score survive, with ordinary variation between runs taken into account, and lower-scoring ones are not kept. All changes that fit still get tested before that filter is applied. The `/claude-api latency-optimize` workflow calls this "No drop" and uses it by default.